**I created a session with the `ant` CLI. How do I give the agent its task?**

*New to Managed Agents. I expected a prompt box, but I only have a session ID.*

You talk to a Managed Agents session by sending it events, and a prompt is an event of type `user.message`. With the session ID stored in `$SID`, run:

```sh
ant beta:sessions:events send --session-id "$SID" \
  --event '{type: user.message, content: [{type: text, text: "Summarize X"}]}'
```

The `--event` value carries a `content` list, here a single `text` block holding the instruction. Replace "Summarize X" with your own task. The command lives under the `beta:` prefix, so the CLI adds the matching `anthropic-beta` header for you.